**Existing Claude API BAAs and the December 2, 2025 date**

A Business Associate Agreement (BAA) signed for Claude API usage before December 2, 2025 covers API usage only. It does not extend to the HIPAA-ready Enterprise plan, so adding that plan requires signing a new BAA with the Anthropic account team. BAAs signed after December 2, 2025 can cover both API usage and the Enterprise plan under a single agreement.